Anthropic's Enterprise AI Transformation Guide for Retail organizes its approach in three parts. The first is to lay the foundation, which the guide ties to stakeholder alignment and governance. The second is to launch strategic pilots that are designed for quick, impactful wins. The third is to scale what works, and to build organizational capability while doing so.